Proving that a follow-up review really continues an earlier one is possible when the reply must repeat the earlier review's id and its finding ids. A schema passed as `output_format` enforces this, so code can assert on the link between runs. The session itself carries over because `session_id` is taken from `ResultMessage`, saved between invocations and used with `resume` next time. This Claude Agent SDK approach comes from the Claude Cookbooks recipe "Build a Scheduled Repository Reviewer."